**D&B Risk Analytics: a Dun & Bradstreet plugin for Claude**

Dun & Bradstreet offers a plugin called D&B Risk Analytics through the Claude marketplace, at claude.com/marketplace/plugins/dnb-risk-analytics, where an "Add to Claude" link lets a user add it to Claude. Its tagline reads "Execute risk workflows powered by the D&B Commercial Graph™".

The company describes the plugin as a way for teams to carry out risk workflows. The examples it gives are KYC/KYB (know-your-customer and know-your-business checks), entity resolution, screening and alert triage, and it adds "and more", so the list is not presented as complete. According to Dun & Bradstreet, this work draws on relationship-aware business context from the D&B Commercial Graph™.

Two ingredients, in the company's account, support these workflows. The first is verified risk data, anchored in the D‑U‑N‑S® Number, which Dun & Bradstreet calls the global standard business identifier. The second is policy-driven logic. Together, the company says, they provide the foundation for consistent decisioning across systems of record and for scalable risk operations in regulated environments.

The marketplace listing names 24 tools. Every name follows one pattern: it begins with "RA" and ends with "Tool". RAPortfolioTool opens the list, followed by RASearchTool and RAOverviewTool, and RAHistoryTool appears near the end. The remaining twenty names refer to scores, finances, ownership, public filings, screening and alerts, among other subjects.